**Client-side timeout headers in the Java client**

Sending client-side timeout headers was a behavior that Anthropic's Java client took on as of February 12, 2025. A cleanup that dropped unnecessary enums landed on the same date. Both belonged to release 0.2.0 of the Anthropic Java SDK (anthropic-sdk-java). Granular timeout configuration was a separate feature that arrived later, in 0.6.0 on March 5, 2025.